Turning a feature on in your settings doesn't always carry over to the Code tab of Claude Desktop. One experimental feature stays out of Desktop sessions when they start, whether or not it has been switched on, and using it takes the Claude Code CLI running in a terminal. The feature with this limit is Code Mode.